Stairwell, a cybersecurity company and Claude Platform customer, selected Claude for two key advantages, according to Anthropic's case study of the company. The first was Claude's ability to process massive amounts of security data. The second was its natural ability to understand complex technical information without extensive guidance.